A hospital's chief medical officer is considering a tool that condenses patient charts, and her physicians ask how they would know a summary is right. Epic, the healthcare technology company behind MyChart, faced the same question.

Seth Hain, Epic's SVP of R&D, told Anthropic that organizations need to be able to evaluate AI before taking it into production and to monitor it on an ongoing basis. His example was an early capability Epic released: a summarization of the medical record that included links to the parts of the record where clinicians could go and verify. According to Hain, that provided a foundation, so that as an organization moves to more agentic capabilities, both the organization and its users already have confidence.